**Q: Why the exact match on company domain in Prospector? Wouldn't a fuzzy match be more forgiving?**

A fuzzy match brings back the wrong companies. The Common Room contact-research skill says that `like` returns unrelated companies, so it requires an exact match: `ProspectorCompany` with `groupWebsite` `eq` the domain. This lookup happens when a person has been found in Prospector, the dataset the skill uses for people outside your workspace, and their company isn't in Common Room either. In that query Claude is told to request six fields: `description`, `employees`, `revenueRange`, `subIndustry`, `technologies` and `location`.